Fatima builds a research assistant that runs on her own infrastructure. She wants it to be able to fetch web pages and sees no need for its default text-search tool.

The Anthropic Python SDK's self-hosted worker, `client.beta.environments.work.worker(...)`, accepts the same tool type as `client.beta.messages.tool_runner`, so she can filter or extend the defaults. Its `tools` argument is a factory, called once per claimed session with that session's `AgentToolContext`. The claude-quickstarts Modal demo shows the pattern:

```python
from anthropic.lib.tools import beta_async_tool
from anthropic.lib.tools.agent_toolset import AgentToolContext, beta_agent_toolset_20260401

@beta_async_tool
async def fetch_url(url: str) -> str: ...

def tools(env: AgentToolContext):
    # drop grep, add a custom tool
    return [t for t in beta_agent_toolset_20260401(env) if t.name != "grep"] + [fetch_url]

client.beta.environments.work.worker(..., tools=tools)
```

`beta_agent_toolset_20260401(env)` returns the defaults, the list comprehension removes `grep`, and `@beta_async_tool` turns her function into a custom tool.